**SEP-3392: the stage lives in a directory**

SEP-3392 (Extension Lifecycle, created 2026-09-25) shows a Model Context Protocol (MCP) extension's stage through a directory such as `specification/beta/`, not through the repository name. One repository can then hold work at several stages, and no rename is needed that would break package names or module paths. There is a cost: GitHub does not redirect a moved path, so links to the old path on the default branch break. Links to a tag or commit keep working, and the extensions page on the MCP website is the stable entry point.